# How to move a Messages API integration from Claude Mythos 5.1 to Claude Mythos 5.2

Claude Mythos 5.2 is available only to organizations verified through Anthropic's verification programs, so confirm access before you start.

**1. Swap the model ID.** In Python:

```python
model = "claude-mythos-5-1"  # Before
model = "claude-mythos-5-2"  # After
```

**2. Update the advisor.** The advisor tool (beta) pairs the executor, the model running your request, with a second model named in the advisor's own `model` field. When Claude Mythos 5.2 is the executor, set that field to `claude-mythos-5-2` or `claude-fable-5-2`.

**3. Replace the computer use tool.** Declare `computer_toolset_20260801` and rework your agent loop for the toolset. Claude Mythos 5.2 answers the older `computer_20251124` tool with a 400 error on every platform other than Amazon Bedrock.

**4. Return thinking blocks untouched.** The `thinking` blocks in a response carry the model's reasoning. Send each one back exactly as received on every turn, even when it is empty.

**5. Test hand-built history.** If your code assembles the `messages` array itself, test it against `claude-mythos-5-2` for edits to earlier turns, and fix each `prefix_binding_mismatch` entry that turns up. Keep the history append-only from then on: add new turns at the end and leave old ones alone. The prompt cache stays warm as a side benefit.

**6. Check for refusals first.** When a response has `stop_reason: "refusal"`, read `stop_details.category` before you look at the content.

**7. Replay stored conversations through the right account.** The API discards Claude Mythos 5.2 thinking blocks produced by a different account. Use the account that created the conversation, or one linked to it.

After these changes, re-run your effort sweep and take new cost and latency baselines.